Semgrep is a cybersecurity company based in North America, listed as a small company in Anthropic's customer case study about it. The case study says Semgrep uses Claude in Amazon Bedrock to power many of the AI-assisted features it offers customers. Those features help developers detect code vulnerabilities, filter them, and fix them more effectively. They are also meant to minimize false positives, the security alerts that turn out not to be real problems and that waste engineering time.